**`helm uninstall mcp-tunnel` and `docker compose down`**

These commands stop an MCP Tunnels deployment. MCP Tunnels is the private beta feature that connects Claude to private-network MCP servers. Removing credentials is a separate step. On Kubernetes, the credentials Secret outlives the uninstall because the setup Job created it and Helm did not.

```shell
# Stop
helm uninstall mcp-tunnel -n mcp-tunnel      # Helm
docker compose down                          # Compose

# Remove stored credentials
kubectl delete secret mcp-tunnel -n mcp-tunnel   # Helm
sudo rm -rf tunnel-data                          # Compose
```

During teardown, archiving the tunnel comes between the two stages.